**I switched on "Open agents view by default" and now `claude` never gives me a normal conversation. Am I stuck with it?**

You aren't. The `defaultToAgentsView` setting in Claude Code changes what `claude` does when it's run with no arguments: it opens agent view, the research-preview screen for background sessions. To get a regular session while the setting is on, pass a prompt on the command line:

```bash
claude "fix the login test"
```

To go back to the old behavior, turn the setting off. You can do that in a regular session, or in a session you attach to from agent view by pressing `Enter` or `→` on its row:

```text
/config defaultToAgentsView=false
```